`GET /v1/organizations/analytics/user_cost_report` is the User Cost Report endpoint of the Claude API, listed in the API reference under the beta organization analytics endpoints with the operation title "Get Per-User Cost". It returns cost broken down per user, in USD, across a date range. Anthropic's documentation labels the operation [Legacy].

```
GET /v1/organizations/analytics/user_cost_report
```